A Go program that needs to create a message by sending POST /v1/messages does so through the `Messages` group on the client of the Anthropic Go SDK. The request is described by an `anthropic.MessageNewParams` value, and the result arrives as `(*anthropic.Message, error)`. The method that performs this call is `client.Messages.New`, and a `context.Context` goes first in its argument list.

```go
// ctx is a context.Context; params is an anthropic.MessageNewParams
message, err := client.Messages.New(ctx, params) // POST /v1/messages
```